Two habits help keep usage from draining on work that doesn't need it. The first is opening a new conversation for each new task, because every message sent causes the entire conversation to be reread, and a lengthy one may cost more usage. The second is looking over scheduled tasks from time to time and switching off unneeded ones, since they also count against the limit. Anthropic recommends both for Claude Cowork in its article "Working with Claude Fable 5 in Claude Cowork."